**Can one response handler cover both file downloads and artifact downloads in the Compliance API?**

No, it needs two branches. In the Claude Compliance API, available to Claude Enterprise organizations, the file content endpoint streams the stored file as a chunked binary response, so you write those bytes to disk as they arrive.

The artifact content endpoint returns a JSON object that you parse. An artifact is a versioned document, such as code or Markdown, that Claude generated or updated in a claude.ai chat. Three fields in that object matter here:

- `content` holds the text of exactly one version, the one whose `version_id` you requested.
- `title` describes the artifact, for example "Dashboard Requirements Draft".
- `artifact_type` also describes it, for example `text/markdown`.

Save the `content` value as the document and keep the other two fields as descriptive data.